A wedding photographer wants a desktop tool that renames and clears out thousands of image files without stopping for approval on each one. A friend at another studio has offered her one built with Claude. She asks whether she can let it loose on her folders.

That work needs "Full computer access," the highest permission level of Claude's "Install as app" beta feature, which turns a Claude artifact into a Mac or Windows app. At this level, apps can ask to run programs and read, change, or delete the user's files without asking each time.

She can't grant it to her friend's app. Full access can only go to apps a user made or, on Team and Enterprise, apps made by people in the same organization. She could build her own. Anthropic doesn't review apps before installation, so it advises giving full access only to apps the user trusts.